The Zoom plugin's iOS Video SDK skill, part of a partner-built Claude plugin in Anthropic's knowledge-work-plugins repository, covers two areas beyond the interface itself. One is session state, which the skill manages through tokenized join, meaning that the app enters a session with a token, and through event callbacks from the SDK. The other is media and communication: camera, mic, share and chat, along with advanced media flows that the skill treats as optional.